**There seem to be several ways to authenticate an MCP server in a Claude Code plugin. Is OAuth the natural pick for a cloud service, and what about the rest?**

OAuth is indeed the match for cloud services, and the plugin-dev toolkit's MCP authentication reference calls it the easiest for users. The reference advises choosing the method that fits the MCP server's requirements, and pairs the other three methods this way: Bearer tokens suit API services, environment variables suit stdio servers (credentials passed through the `env` block), and dynamic headers suit complex auth flows. Dynamic headers are those produced by a `headersHelper` script that prints them as JSON.